**Deleting a Message Batch that is still running**

*I submitted a big Message Batch to the Claude API with the wrong prompt, and it's still going. I figured I'd just fire a DELETE at it and that would stop everything and clean it up in one go. Right?*

No, deletion doesn't work on a running batch. The Claude API allows a Message Batch to be deleted only once its processing has finished. For a batch that is in progress, the order is to cancel it first and delete it afterward. So in your case, cancel the batch with the wrong prompt, and then send the DELETE request to `/v1/messages/batches/{message_batch_id}` with that batch's ID in the path.